**Do only models get deprecated on the Claude API?**

*Our maintenance checklist tracks retirement dates for the Claude model IDs we use. I've always treated the rest of the request body as permanent. Is that safe?*

No, your checklist needs a second item. Anthropic occasionally deprecates request parameters as well, when they no longer apply to current Claude models. A request can therefore name a fully supported model and still fail because of a field it sends. The sampling parameters `temperature`, `top_p` and `top_k` are a concrete case: Claude API version `2026-10-21` removes them, and sending one on that version returns a 400 error. Anthropic's model deprecations page lists parameter deprecations alongside model ones, each with a status, a behavior and a recommended replacement.